**A 403 with no stated reason when a profile cannot be billed**

When billing is not possible for the user profile on a Claude API request, the caller can receive HTTP status 403 with no explanation of why. User profiles represent the end customers that a platform serves. The reason is left out of the response, and no narrower error code is supplied. The details object has the type `UserProfileNotBillableErrorDetails`, and the code that identifies this error is:

```
error_code: "user_profile_not_billable"
```